Phases 3 and 4 finish the agent build order in `prompts/BUILD_PLAN_TEMPLATE.md`, a file in the archived anthropics/riv2025-long-horizon-coding-agent-demo repository. In Phase 3 the coding agent wires `VITE_API_URL` into the frontend so that it connects to the live API. In Phase 4 it polishes the UI, writes tests and makes the final commit.

```
Phase 3: Wire VITE_API_URL into frontend, connect to live API
Phase 4: Polish UI, write tests, final commit
```